**I was treating my Claude Platform on AWS workspace as global and setting whatever region was handy. Does the region really matter?**

Yes, it does. Each Claude Platform on AWS workspace is bound to a single AWS region, so the region you configure should be the one your workspace belongs to. All AWS commercial regions are supported. The SDK clients read two environment variables automatically: `ANTHROPIC_AWS_WORKSPACE_ID` for the workspace ID and `AWS_REGION` for its region.

```bash
export ANTHROPIC_AWS_WORKSPACE_ID='wrkspc_01AbCdEf23GhIj'
export AWS_REGION='us-west-2'
```

Those two values are examples. Replace them with your own workspace ID and the AWS region to which that workspace is bound.